Tidying up after a deployment, a contractor on a wedding-planning assistant is about to delete the folder of certificate files from his laptop. He set up MCP tunnels on Claude Platform (research preview) with the Helm chart in manual provisioning mode, and he figures the cluster already has what it needs.

Two CA files in that folder have different futures. The certificate, `data/ca.crt`, is the one he registers in the Claude Console. The private key, `data/ca.key`, has to be stored somewhere durable and secure, because signing a fresh server certificate at renewal time requires it.

Renewal will come around. The standard signing command issues the server certificate with `-days 90`, and manual mode (`setup.enabled: false`) has no cert-renew CronJob. The two Secrets he created for the chart hold the tunnel token, `tls.crt` and `tls.key`, so the CA key is not among them. He moves it to safe storage first.